**Which model Claude Desktop starts on when Opus 4.6 is not allowed**

Where a policy does not permit Opus 4.6, Claude Desktop's starting model became Sonnet 5.5 as of Claude Code release 2.1.332. That model took over from Sonnet 4.5 as the second item in a built-in list of models. The list in question belongs to the Claude apps gateway.